**Q: I just heard about Claude for Small Business for the first time. Is it a brand-new product that launched with this batch of workflows?**

No, it came out earlier. Anthropic launched Claude for Small Business in May as a set of connectors and ready-to-run workflows that put Claude inside the tools owners depend on. The later announcement, which covered new workflows, 27 new integrations and a fall schedule of workshops and webinars, was an expansion of that product. By the time of that announcement, Anthropic reported that Claude for Small Business had been installed more than 900,000 times since its May launch.